**Troubleshooting: a Claude Code Setup hook seems to do nothing**

`Setup` is the Claude Code hook event that fires on `claude --init-only`, `claude -p --init` and `claude -p --maintenance`. Several of its normal behaviors can look like failures.

*The terminal stays blank after `claude --init-only`.* Silence is what success looks like for this flag. For proof that the hooks ran, start again with `claude --debug-file <path> --init-only`, where `<path>` is the log file you want, then search that file for the Setup and SessionStart hook entries.

*The hook exited with an error code, yet the run went on.* A `Setup` hook has no power to block. Execution continues whatever exit code the hook returns.

*The hook printed JSON, and Claude never received the context.* Claude Code throws away a `Setup` hook's JSON output fields on every exit code. That covers `systemMessage`, `continue` and `hookSpecificOutput.additionalContext`, among others.

*The hook's stdout and stderr are missing from a `-p` run.* In non-interactive mode, the hook's stdout, stderr and exit code show up in the run's output only as `hook_response` events, and only when the launch includes `--output-format stream-json --verbose`:

```bash
echo "Summarize the repository" | claude -p --init --output-format stream-json --verbose
```

*The script calls `claude -p --init` with no prompt.* Starting or continuing a conversation with `-p` needs a prompt, passed as an argument or piped on stdin. There are two exceptions: a `SessionStart` hook supplies `initialUserMessage`, a string used as the first user message, or you resume a session that has a deferred tool call.